# Comparing Resolution Options with Subscription Limits in Zoom's Windows Video SDK

The Windows rendering example in the Zoom plugin's Video SDK skill (`partner-built/zoom-plugin` in `anthropics/knowledge-work-plugins`) gives two lists that are useful to read side by side: the resolutions that a Canvas API subscription can request, and the reasons that a subscription can be refused. A subscription here means binding a window to a user's video so that the SDK renders into it.

**The smaller sizes.** `ZoomVideoSDKResolution_90P` is 160x90 and meant for thumbnails. `ZoomVideoSDKResolution_180P` is 320x180 for small previews, and `ZoomVideoSDKResolution_360P` is the standard 640x360. None of the fail reason names mentions these sizes.

**The larger sizes.** `ZoomVideoSDKResolution_720P` (1280x720, HD) and `ZoomVideoSDKResolution_1080P` (1920x1080, Full HD) do appear in the names of fail reasons:

- Reason 1, HasSubscribe1080POr720P, reports that the application already holds an HD subscription at 1080p or 720p.
- Reason 2, HasSubscribeTwo720P, reflects a maximum of two 720p subscriptions.
- Reason 5, HasSubscribeVideo1080POr720PAndOneShare, is described as a subscription limit having been reached.

**Limits whose names carry no resolution.** Reason 3, HasSubscribeExceededLimit, signals that there are too many subscriptions. Reason 4, HasSubscribeTwoShare, concerns share subscriptions, of which the maximum is two.

The example attaches explicit numbers only to the caps behind reasons 2 and 4, both of which are two. For reasons 3 and 5 it states that a limit was hit without giving a figure.